Ties and small inversions between the times of adjacent messages are normal in a remote (cloud) session transcript. When you store a transcript that the Compliance API returned for a Claude Enterprise organization, preserve the order of the `data` array as delivered, because that order is the one to trust. The oddities arise because each message's time is a commit timestamp. That timestamp is the `created_at` value, and re-sorting on it is the step to avoid.